**Making security best practices the default in a Claude Code session**

Having Claude follow security best practices by default is the stated goal of one mechanism available for Claude Code. Secure coding guidance is supplied when a session starts, and it is supplied again alongside every prompt rather than only once. These injected instructions are called secure coding defaults, and they come from the Semgrep plugin listed in the claude.com plugin marketplace.